**Simplify the pattern when strict mode can't compile it**

Some regular expression features are beyond what the Claude API's strict mode compiles for a tool with `strict: true`. A backreference like `\1` is one, a word boundary like `\b` is another, and a large `{n,m}` repetition range is a third. Placing any of them in the schema's `pattern` makes the request fail, and the way forward is a simpler expression. This failure is reported as `Unsupported regex feature in pattern field: ...`, where the dots stand for variable text.